# How to trace a service account's history with the Claude API compliance activity feed

Three activity types in `GET /v1/compliance/activities` describe the life of a service account: `platform_service_account_created`, `platform_service_account_updated` and `platform_service_account_archived`. All three include the tagged `service_account_id`, which looks like "svac_...".

1. Request the three types with the `activity_types[]` filter, which cannot be combined with `exclude_activity_types[]`.

   ```
   GET /v1/compliance/activities?activity_types[]=platform_service_account_created&activity_types[]=platform_service_account_updated&activity_types[]=platform_service_account_archived
   ```

2. Keep paging until `has_more` is `false`. A page can hold fewer than `limit` activities while more remain.

3. Group the results by `service_account_id`.

4. Take the starting role from the creation record. Its `organization_role` is the organization role that the account was created with. Expect "admin" or "developer" in the typical case, and accept any other string, because a role that the service does not recognize is stored verbatim.

5. Read the changes from each update record. The optional `updates` array holds one object per changed field, with `type`, `previous_value` and `current_value`. The `type` is `description`, `organization_role` or `unspecified`. A move from developer to admin could look like this:

   ```json
   "updates": [
     {
       "type": "organization_role",
       "previous_value": "developer",
       "current_value": "admin"
     }
   ]
   ```

   Allow for update records in which the array is missing.

6. Mark the account as archived when a `platform_service_account_archived` record carries its ID. The record's `actor` field shows who or what performed the action.